**Coming from other webhook systems, I expected to write the payload straight into my database. Why is Anthropic's so thin?**

It's thin on purpose. A Claude Managed Agents webhook event (beta, header `managed-agents-2026-04-01`) gives you the event's `type` and `id` and leaves out the full object. Your handler is expected to fetch the object directly with a `GET` call and store what comes back. There are two reasons for the design. A retried delivery can't hand you stale data, and every delivery stays small. After a `session.updated` event, for example, you fetch the session to see its current name or configuration. Deletion events such as `session.deleted` are the exception, because nothing is left to fetch.